# Four questions for triaging a failed Test setup

**Test setup** checks an Amazon S3 bucket connected in the Claude Console's **Connect storage** dialog for Enterprise Frontier Safeguards (EFS, beta).

**1. Did the test run?** If Anthropic couldn't run it, retry in a few minutes, and tell your Anthropic account team if that message persists. Continue when the first failure begins "Anthropic could not assume the verify role" and others say a role "must have the setup template's trust policy". Correct setups can show this too.

**2. Are the role names fixed on a bucket that never passed?** Names like `anthropic-efs-ingest` then point to an earlier setup file, and changing the roles won't help. Delete the storage destination and reconnect with a new bucket name and the dialog's file or values. With Terraform, use a new folder and don't apply in the earlier one. Afterward, you can remove the earlier roles if no other bucket uses them, then delete the unused bucket.

**3. Otherwise, do the inputs match?** Setup must have completed with the dialog's file or values, in the AWS account and region you entered. Changing either entry means deleting the destination and connecting a new one. A file copied from elsewhere can create role names the test can't find, and needs the same reset plus a new bucket name and the dialog's file.

**4. Was the command edited?** Running it as shown gets the external ID and role names right. After changing the organization ID, rerun the dialog's command, adding what Terraform's message asks for if it stops. With CloudFormation, if you changed `RoleDigest`, or changed the organization ID and your stack's name differs from the dialog's, first open the stack that deployed successfully and check **Created time** (**Stack info**) and `BucketName` (**Outputs**).